# Worked Example: Renaming External Storage on Claude Platform on AWS

An administrator wants a clearer label on an External Storage, the bucket in the organization's own cloud account to which Anthropic writes inference data from every Workspace the storage is attached to. The organization works through Claude Platform on AWS and uses the beta Update External Storage endpoint.

**Finding the ID.** The storage's `provider_config` looks like this:

```json
{
  "account_id": "111122223333",
  "bucket_name": "acme-safety-retention",
  "region": "us-east-1",
  "type": "aws"
}
```

Because `type` is `aws` and the call goes through Claude Platform on AWS, the ID is the bucket ARN, `arn:<partition>:s3:::<bucket_name>`. Here that becomes `arn:<partition>:s3:::acme-safety-retention`, with `<partition>` replaced by the partition of the bucket's region, `us-east-1`. The administrator stores that ARN in `EXTERNAL_STORAGE_ID`.

**Sending the request.** The call goes to the regional AWS host and is signed with AWS credentials through curl's `--aws-sigv4` and `--user` options. The placeholder `x` stands for the new name.

```bash
curl https://aws-external-anthropic.$AWS_REGION.api.aws/v1/organizations/external_storage/$EXTERNAL_STORAGE_ID \
    -H 'Content-Type: application/json' \
    -H 'anthropic-version: 2026-10-21' \
    -H 'anthropic-beta: efs-2026-10-01' \
    --aws-sigv4 "aws:amz:$AWS_REGION:aws-external-anthropic" \
    --user "$AWS_ACCESS_KEY_ID:$AWS_SECRET_ACCESS_KEY" \
    -H "x-amz-security-token: $AWS_SESSION_TOKEN" \
    -H "anthropic-workspace-id: $ANTHROPIC_AWS_WORKSPACE_ID" \
    -d '{
          "display_name": "x"
        }'
```

Alongside the version and beta headers, the request carries the session token in `x-amz-security-token` and the workspace in `anthropic-workspace-id`.

**Handling failure.** If the call is rejected, the administrator inspects `error.details.error_code`. A 400 may carry `invalid_storage_arn` and a 403 may carry `sandbox_egress_restricted`, and the general Claude API HTTP errors remain possible as well.